The Common Room plugin's compose-outreach skill restricts what goes into LinkedIn outreach. Its formats guide allows no attachments and no links in the first message, and it rules out selling with the line "No pitch — just open a door". The guide's example follows these constraints: it mentions the recipient's post, offers to share what the sender's team has learned, and ends with "Open to a quick chat?" The plugin is partner-built and lives in Anthropic's knowledge-work-plugins repository.